For minutes at a time, a solar installer's quoting tool shows a blank panel while its agent works, and sales staff cannot tell activity from failure. Two event types on a Claude Managed Agents session stream fill that gap. An `agent.tool_use` event reports a tool call and carries the tool's name in `$event->name`. A `session.error` event reports a problem, and its message is read null-safely. In the PHP SDK, with `$stream` opened by `$client->beta->sessions->events->streamStream()`:

```php
foreach ($stream as $event) {
    match ($event->type) {
        'agent.tool_use' => print("\n[Using tool: {$event->name}]\n"),
        'session.error' => printf("\n[Error: %s]", $event->error?->message ?? 'unknown'),
        default => null,
    };
}
```

The `?->` operator and the `?? 'unknown'` fallback mean a line still prints when the error object or its message is missing. The production loop additionally needs its exit checks on `session.status_idle` and `session.status_terminated`.